Between three and five major trends is the number of secular tailwinds (long-term forces working in a sector's favor) that an industry report should name under Anthropic's landscape workflow. The report also addresses headwinds and risks, regulatory developments, vectors of technology disruption, and trends in mergers and acquisitions (M&A) and consolidation. This list forms the Key Trends & Drivers part of the sector-overview skill in the anthropics/financial-services GitHub repository.